When Claude asks a chess-training site's agent to test a package, the developer's code starts a thread and replies with the bare word "OK". That reply has the form of a finished answer, although no test has completed yet.

Async tools on the Claude Messages API, available on models that support them, have a reply for this moment: the running result. It is a `tool_result` that names the call by its `tool_use_id` and sets `status` to `"running"`. Anthropic's Python example submits the work to a `ThreadPoolExecutor` first and only then returns it:

```python
packages[tool_use_id] = package
running[tool_use_id] = executor.submit(run_tests, package)
return {
    "type": "tool_result",
    "tool_use_id": tool_use_id,
    "content": f"Started the tests of {package}. They are still running.",
    "status": "running",
}
```

The dicts `packages` and `running` record the package name and the future under the call's ID. The content says in words which package started and that it has not finished. The final result follows later.